**Briefing for a technical lead: adaptive thinking in four points**

A lead who is approving Claude for a help desk product usually asks what the feature does, what it takes to enable, and where it runs.

**What it does.** With adaptive thinking, the choice about reasoning belongs to Claude. Request by request, it settles whether to think and for how long, and the developer supplies no token budget. A help desk receives password questions alongside tangled billing disputes, which is the kind of mixed traffic the feature suits: the disputes receive the reasoning they need, and the routine questions stay quick.

**What it takes to enable.** The request carries one field, `thinking`, with the value `{"type": "adaptive"}`. On a model that would otherwise answer without thinking, this field turns the feature on. On a model that already thinks by default, the identical request works too.

**Which models qualify.** By family:

- Opus: claude-opus-5-6, claude-opus-5-5, claude-opus-5, claude-opus-4-8, claude-opus-4-7, claude-opus-4-6
- Sonnet: claude-sonnet-5-6, claude-sonnet-5-5, claude-sonnet-5, claude-sonnet-4-6
- Haiku: claude-haiku-5-5 and no other
- Fable: claude-fable-5-2, claude-fable-5-1, claude-fable-5
- Mythos: claude-mythos-5-2, claude-mythos-5-1, claude-mythos-5, claude-mythos-preview

**Where it runs.** The feature has stable status on the Claude API, Claude Platform on AWS, Amazon Bedrock, Amazon Bedrock (bedrock-runtime), Microsoft Foundry, and both forms of Claude Models on Google Cloud, the Anthropic managed one and the Google managed one. It is eligible for zero data retention (ZDR), with the qualification that restrictions apply to Covered Models.